**Diagrams in artifacts that stay readable in light and dark themes**

If you want Claude to write inline SVG for an artifact that remains legible in both light and dark themes, Claude Code bundles guidance for it. The same guidance tells Claude when a diagram is useful and what it should show. Load it by running the skill `/artifact-diagramming`. Not every session with artifacts offers the skill, and the minimum Claude Code version is v2.1.221.